**The notes directory pattern in Claude Code**

A notes directory is an advanced memory pattern for Claude Code, used by one engineer on the Claude Code team. It has two steps. First, tell Claude to maintain a notes directory for every task and project, with an update after every pull request. Second, point `CLAUDE.md`, the file of rules and learnings kept for Claude, at that directory.